A gallery assistant is preparing wall text for a code-generated piece made with Claude and needs to know how long the accompanying title and statement are supposed to be. The algorithmic-art skill in Anthropic's anthropics/skills GitHub repository sets both lengths for its algorithmic philosophy, the written description of a computational aesthetic movement that precedes the p5.js code.

Claude is told to name the movement in 1-2 words. The skill's sample names are "Organic Turbulence", "Quantum Harmonics" and "Emergent Stillness". Claude then articulates the philosophy in 4-6 paragraphs, which the skill wants "concise but complete". The assistant can therefore plan around a name of one or two words and a statement of four to six paragraphs, delivered as a .md file.